**Model Context Protocol: Advanced topics**

"Model Context Protocol: Advanced topics" is a Claude Academy course on MCP, the Model Context Protocol, which connects Claude to external services. It contains 11 lessons and 1 quiz. Claude Academy offers it in addition to its introductory MCP course, Introduction to Model Context Protocol. The advanced course is listed under "Learn more" on the Claude Platform page, while the introductory one is under "Start here".